`onLocalRecordingPrivilegeRequestStatus(RequestLocalRecordingStatus status)` is the Zoom Meeting SDK callback that receives the result of `RequestLocalRecordingPrivilege()`. The status values include `LocalRecordingRequestStatus_Granted`, `LocalRecordingRequestStatus_Denied` and `LocalRecordingRequestStatus_Timeout`. In the Windows local recording example of the partner-built Zoom plugin, the override switches on `status`, prints a message for each of those three outcomes, and prints any other value in a default branch.

```cpp
case LocalRecordingRequestStatus_Timeout:
    std::cout << "Recording privilege request: TIMEOUT" << std::endl;
    break;
```